**Accepted and rejected Claude Code file changes**

How often do developers accept what Claude Code proposes when it modifies files? A Claude Enterprise organization can answer that tool by tool. For `write_tool`, `notebook_edit_tool`, `multi_edit_tool` and `edit_tool`, there is one number for proposals that were accepted (`accepted_count`) and another for proposals that were rejected (`rejected_count`). All four pairs are grouped under `claude_code_metrics.tool_actions`, which the Claude API's beta List User Activity endpoint (`GET /v1/organizations/analytics/users`) returns to callers holding the `read:analytics` scope.